`/regulatory-legal:policy-redraft`, the policy redrafting skill in Anthropic's claude-for-legal repository, tells Claude what to do when a red flag suggests a rule may not be in force, for example when the rule is more than 12 months old. Claude is to check through a research MCP, through web search if it is enabled, or at the Federal Register docket. It looks for delays, stays, injunctions, rescission proposals, vacatur or amendments. If the rule can be verified as in force, the redraft proceeds.